Whether a scheduled task is turned off when a GitHub account is unlinked depends, in Claude Code on the web, on how the task runs. Tasks run under Claude's agent identity get switched off. Those that are members' own, on the unlinked account's repositories, used to be switched off too and are now left on. The change is listed under Claude Code 2.1.334.